`budget_reached` is the `stop_reason.type` that a Claude Managed Agents session reports on `session.status_idle` after it hits its spend cap and pauses. The state is not terminal, yet no event sent to the session can resume it. Only an update to the session's `budget` does: change it, typically by raising it, or remove it. A client reading the event stream should break on this value and treat the session as done, unless it intends to make that budget update.